Compliance Access Keys authenticate calls to the Security posture endpoint of Claude Platform's Compliance API, which reports an organization's evaluated security controls. The key travels in the `x-api-key` header, as in this cURL argument:

```bash
-H "x-api-key: $ANTHROPIC_COMPLIANCE_ACCESS_KEY"
```

It has to cover the organization being read, and it needs one of two scopes: `read:compliance_org_data` or `read:org_audit`. Either scope is enough.